**`server.conf` for Anthropic federation**

`server.conf` holds SPIRE Server's configuration. For Workload Identity Federation with the Claude API, its `jwt_issuer` must be set and must point at the public URL of the OIDC Discovery Provider, the helper that publishes the trust domain's discovery document and signing keys. This excerpt shows only the federation-related settings, including a default lifetime for JWT-SVIDs (signed workload identity tokens), and is not a complete deployment config.

```text
server {
    trust_domain         = "prod.example.com"
    jwt_issuer           = "https://oidc-discovery.prod.example.com"
    default_jwt_svid_ttl = "5m"
    # ...
}
```